**Fresh data during a task: tool or resource?**

Some data changes between the moment a person sends a message and the moment Claude needs it, as meeting room availability does when bookings arrive throughout the day. An MCP resource attached to the message would hold the state from sending time. What Claude needs is something it can call mid-task, as often as the work requires current information. On an MCP server that means a tool, even when nothing is modified, which is why a lookup like `find_available_rooms` is built as one.